**Can I roll out my Claude Opus 5.6 tool definition changes to conversations that are already underway?**

Start them in new conversations. When you migrate Messages API code to Claude Opus 5.6 (`claude-opus-5-6`), any step that alters `tools` or `system` belongs in conversations that begin after the change. Applying such a step mid-conversation is riskier, because you might need to drop the blocks that fail.

The field names vary by SDK: `tools` is `Tools` in C# and Go, while `system` is `system_` in Ruby and `System` in C# and Go.

The list of migration steps also isn't universal. It depends on the model you're leaving, so work out the steps for your starting model before you edit anything.